`tests.json` is an example name for a structured file in which Claude keeps track of its tests during a task that spans multiple context windows. The recommended practice is to ask Claude to create the tests before it starts the work itself and to record them in a structured format of this kind. Doing so improves Claude's long-term ability to iterate on the task.